A developer prototyping a recipe-scaling agent for a catering business runs her script, gets an ID back with no error, and waits. Nothing happens, and the agent never produces a shopping list.

Her script only completed the first of two steps. In Claude Managed Agents (beta), creating a session without `initial_events` registers it but starts no work. A task is delegated by sending the session a user event. Alternatively, the first event can go in the create request through `initial_events`, an optional array of events processed in order. A non-empty list starts the agent loop in that same call, and the session begins in the `running` status.

To start the session she already has, with the Python SDK:

```python
client.beta.sessions.events.send(
    session.id,
    events=[
        {
            "type": "user.message",
            "content": [
                {"type": "text", "text": "Scale the lasagna recipe to 80 guests."}
            ],
        },
    ],
)
```